An engineering manager oversees a mixed stack: data pipelines in Python, a web front end in TypeScript, and a few services in Go and Rust. Before recommending a code-analysis add-on for Claude to her teams, she needs to know whether one tool covers all of those languages.

Serena, an MCP server for semantic code analysis listed in the Claude plugin marketplace, supports over 30 programming languages. The ones its listing names are Python, JavaScript, TypeScript, Java, Rust, Go and C++, so her four languages are all on that list. Serena relies on Language Server Protocol integration to deliver precise code understanding, and the tools it gives Claude retrieve and edit code at the level of symbols such as classes and functions.